`oauth_scope` is a setting on a Workload Identity Federation rule. It determines which Claude API endpoints the access token minted under that rule can call. Five scopes exist:

- `workspace:developer`
- `workspace:inference`
- `workspace:manage_tunnels`
- `org:admin`
- `flagged_messages:read`

If the token is used against an endpoint outside its scope, the request returns HTTP 403.